After an online workshop, one attendee complains of choppy video. The support engineer, Lucas, wants to know who was in the session, whether everyone had trouble or just that person, and what was being shared.

The Zoom Video SDK API exposes participant data through four GET endpoints under a session, listed in the Zoom plugin's Video SDK API reference:

```
GET /videosdk/sessions/{sessionId}/users
GET /videosdk/sessions/{sessionId}/users/qos
GET /videosdk/sessions/{sessionId}/users/{userId}/qos
GET /videosdk/sessions/{sessionId}/users/sharing
```

The first lists the session's users. The second lists QoS (quality of service) for the session's users, and the third returns QoS for one user identified by `userId`. The fourth returns sharing/recording details.

The two QoS operation IDs differ by a single letter: `sessionUsersQOS` is the list and `sessionUserQOS` is the single user. Lucas can compare the attendee's result from the latter with the group's result from the former.